An engineer maintains a video consultation site for an interior design studio. Clients occasionally get stuck in the lobby after a designer has admitted them, and she wants a repair that holds even when the one-off "come in" message never arrives.

For custom waiting room flows on the Zoom Video SDK, the troubleshooting guide in the partner-built Zoom plugin recommends two linked steps: keep the transfer state on the backend, and allow the customer to fetch the transfer details after join. The reason is that the command channel, which carries the transfer message, does not replay history, so a client who was not fully in the waiting session when it was sent misses it. In her app, clicking Admit would record the transfer on the server as well as send the message. A client who missed the message could then retrieve the details from the server and move to the main session.